`ApiKey` and `AuthToken` cannot appear together in an `AnthropicClient` object initializer in the Anthropic C# SDK v13 (Claude API version `2026-10-21`). Only one of `ApiKey`, `AuthToken` and `ClientOptions.Credentials` may be set, and setting a second throws an `ArgumentException`. A `null` value doesn't count. Version 12 sent both key and token, each in its own header.

```csharp
// Throws an ArgumentException in v13
AnthropicClient client = new() { ApiKey = apiKey, AuthToken = token };
```

```csharp
// Works in v13
AnthropicClient client = new() { AuthToken = token };
```